**Expected audience** is a value that the **Client authentication** tab of a Linked billing (beta) OAuth app displays in the Claude Console after the developer clicks **Save**. It tells the identity provider what to put in the `aud` claim of client assertions, the short-lived JWTs that the back end sends to `auth.claude.com`. The claim must hold exactly that value.